**Q: I'm pretty new to Honeycomb. I'd love for Claude to put together a dashboard for me, but I don't know what Honeycomb calls those or what I should ask for. Any pointers?**

Honeycomb calls a dashboard a board. The Honeycomb plugin in the Claude plugin marketplace has a skill for this job, `create-honeycomb-board`, which designs and creates a Honeycomb board with queries and SLOs (service level objectives). You don't need the Honeycomb term to ask for one, because the skill's trigger phrases (the request wordings it responds to) use both words. They include "make a board", "build a dashboard", "create a Honeycomb board" and "make a dashboard in Honeycomb".